budget-reallocation is included in the AdWhispr Ads & Marketing Agent plugin, which is listed in the Claude marketplace. The listing says it moves ad budget "from losers to winners with evidence and explicit approval." It is meant for situations such as a user asking where to shift budget, wanting to scale what works, or wanting to cut what does not.